**Checking `aud` on an MCP server used with Claude**

`aud` holds an access token's audience, and checking it is how an MCP server can meet the MCP authorization spec's requirement to verify that each token was issued for it. The authorization server should issue tokens whose audience is the canonical MCP server URL that Claude sends in the `resource` parameter. The MCP server should accept that canonical value, not demand a byte-for-byte match with what the user typed. A different audience-binding mechanism supported by the token format also works, provided it confirms that the token was minted for this server and not another service.